SEP-932, the Specification Enhancement Proposal that established Model Context Protocol (MCP) governance and was created on 2025-07-08, explicitly tied membership to individuals rather than companies. It gave three reasons. Decisions should put the integrity of the protocol ahead of corporate interests. No single organization should be able to capture the project. Continuity should be maintained when individuals change employers. The proposal has Final status and records the design as it was accepted.